Before every call, a volunteer who organizes meetings for a Model Context Protocol (MCP) interest group creates the calendar entry by hand, copies an agenda template, and pastes a reminder into chat. When he forgets a step, people miss the call. This chore is on the list of initial deliverables of the MCP Infrastructure Working Group, the group chartered to make routine administration self-service. One deliverable is to automate meeting setup, calendars, agendas, and notifications. Another is to add Discord notifications and MCP bridge support for important events. The charter lists these as work to be done, and coordination starts in the Infrastructure Working Group discussion on MCP's Discord, where the volunteer can describe his manual routine. Communications policy itself is outside the group's scope.